Some teams in a Claude Enterprise organization may keep bundles of chats in claude.ai, while others run a single continuing conversation where Claude coordinates related work. The former are classic projects, with IDs that begin `claude_proj_`, and the latter are projects in the new projects experience, with IDs that begin `chan_`. Labeling either kind for cost reports goes through one set of endpoints, the Admin API's project tag endpoints, in beta for eligible Claude Enterprise organizations. Expect `404` for excluded projects, for example ones protected with trusted devices.